**Mapping a Kubernetes service account to an Anthropic service account**

Suppose pods running as `inference-worker` in the `inference` namespace of an EKS cluster should call the Claude API as one Anthropic service account. Their projected tokens carry the subject `system:serviceaccount:inference:inference-worker` and the Anthropic audience. Checking those two claims and pointing them at a `svac_...` target is the job of a Workload Identity Federation rule:

```json
{"name": "prod-inference", "issuer_id": "fdis_...", "match": {"subject_prefix": "system:serviceaccount:inference:inference-worker", "audience": "https://api.anthropic.com"}, "target": {"type": "service_account", "service_account_id": "svac_..."}, "workspace_id": "wrkspc_...", "oauth_scope": "workspace:developer", "token_lifetime_seconds": 3600}
```